An animation studio has an agent that renames and validates render outputs. The frames sit on a storage server reachable only inside the studio network, so the agent's commands have to move there. One engineer has started copying the prompt and tool list into a second "on-site" agent.

That copy is unnecessary. In Claude Managed Agents (beta), the model, prompt, and tools belong to the agent. The environment only decides where tools and code run, so the same agent definition works in an Anthropic-run cloud environment and in a self-hosted sandbox on the studio's machines.

The engineer keeps the existing agent, creates an environment of type `self_hosted`, and references that environment's ID in new sessions and deployments. The studio also runs a worker, the program that executes bash and file tool calls. On the Claude API, the worker authenticates with an environment key generated in the Claude Console.